**My new bucket's `status` has no `healthy` field. Malformed response?**

*Registered an S3 bucket for EFS, fetched it via the Admin API, type is `pending_configuration`.*

The response is fine. For an Enterprise Frontier Safeguards (EFS, beta) Amazon S3 bucket, `status` includes `healthy` and `last_checked_at` when `status.type` is `available`, `active`, or `draining`. Yours isn't activated yet.

`healthy` tells you whether the latest check passed, and `last_checked_at` tells you when that check ran. They are set when the bucket is activated and when it passes Anthropic's check before being attached as `safeguards_storage`. On Claude Platform, the daily check sets them too, provided it reaches a result. A check with no result leaves them untouched, so `healthy` can remain `true` after a bucket stops working.